**I was told that PDFs must be base64-encoded before Claude can read them from Java. Still true?**

Base64 is one of three options. `DocumentBlockParam`, the Claude Java SDK type that represents a document in a message, can also take a PDF URL or the ID of a file in the Files API:

```java
// base64 PDF data
DocumentBlockParam.builder().source(Base64PdfSource.builder().data(base64String).build()).build();

// PDF at a URL
DocumentBlockParam.builder().source(UrlPdfSource.builder().url("https://...").build()).build();

// Files API file ID
DocumentBlockParam.builder().fileSource(id).build();
```

The first two pass a source object to `.source(...)`, while the third hands the ID straight to `.fileSource(...)`. Whichever you choose, wrap the finished block in `ContentBlockParam.ofDocument()` and add it to the request with `.addUserMessageOfContentBlockParams()`.